**Q: Type safety matters to me. Is it something only the Rust or C# MCP SDKs offer?**

It isn't limited to those two. Protocol compliance with type safety is among the things that all official Model Context Protocol (MCP) SDKs support, so it applies to Python, Ruby and PHP as well as to Rust, C#, TypeScript, Go, Swift, Java and Kotlin. Each SDK follows the idioms and best practices of its own language, so see your SDK's documentation and examples for how it's used there. Keep in mind that the SDKs adopt new protocol revisions on their own schedules; each SDK's documentation tells you which revisions it supports.